`C:/Users/<your-user>/.claude/skills` is the Windows location for personal Claude Code skills, where `<your-user>` stands for your own user name. Personal skills are folders of task instructions, each defined in a `SKILL.md` file, that follow you across all your projects instead of being tied to a single repository.